A travel-planning backend in Go uses one Claude model for itineraries and has a home-made "ask a stronger model" tool. When that tool is called, the backend makes a second API request, wraps the answer as a tool result and sends it back. The developer would like to drop this plumbing.

The advisor tool, a beta feature of the Claude API, fits. It pairs the request's top-level model, called the executor, with an advisor model named on the tool. The tool is server-side, so the client does no `tool_result` round-trip and the wrapping code can go.

In the Go SDK he calls `client.Beta.Messages.New`, adds `anthropic.AnthropicBetaAdvisorTool2026_03_01` to `Betas`, and declares the tool:

```go
{OfAdvisorTool20260301: &anthropic.BetaAdvisorTool20260301Param{
    Model: "claude-opus-5-6",
}},
```

An executor such as `claude-sonnet-5-6` pairs with that advisor. The advisor must be >= the executor, or the request returns 400.